Escalation efficiency and deflection rate both concern human involvement in a Claude support chatbot, from different sides. Escalation efficiency, a task metric, compares correctly escalated conversations with those that should have been escalated but weren't, and aims for accuracy of 95 percent or higher. Deflection rate, a business-impact metric, is the share of inquiries that the chatbot handles successfully with no human intervention. Its typical goal is 70–80 percent, depending on how complex the inquiries are.